Olek does quality assurance and has been handed a Python MCP (Model Context Protocol) server written by someone else. He has been reading through the code and keeping a spreadsheet of the tools he finds and the inputs each one takes.

The running server can show him this directly through the MCP Inspector, the browser-based testing tool in the Python MCP SDK. He activates the project's Python environment, has Node.js 22.19 or later installed, and runs `mcp dev mcp_server.py`. In version 2 of the inspector he connects by turning on the switch on the server's card, then opens the Tools tab, which lists every tool the server makes available. Selecting one displays its details and input fields. On a document server, for example, picking `read_doc_contents` reveals a `doc_id` field.